Before rolling out Claude to her agents, Mei, an operations manager at a software startup, wants a checklist of the kinds of systems that could be hooked up, so she can ask the right owners for access.

The Customer Support plugin in anthropics/knowledge-work-plugins gives her seven categories. Each has its own placeholder, a marker that the plugin's files use for whichever tool the user connects in that category:

- Chat: `~~chat`
- Email: `~~email`
- Cloud storage: `~~cloud storage`
- Support platform: `~~support platform`
- CRM: `~~CRM`
- Knowledge base: `~~knowledge base`
- Project tracker: `~~project tracker`

The list is made of categories because the plugin describes its workflows by type of tool rather than by product. Mei can write her company's own tool beside each of the seven entries and confirm that it has an MCP server.